After a sales call, the rep often needs a follow-up email for the customer, a summary for the internal chat, and changes to the CRM. Claude can draft the email, write the summary, and propose the CRM updates from either a transcript or notes of the call. The ready-made skill for this job comes with the Sales plugin and is run by typing `/call-summary` in any chat.